Not every line of an authorization server's metadata changes when Claude's OAuth calls move onto a Claude Enterprise MCP tunnel. The MCP server still has to call certain URLs itself, so their hostnames must remain reachable from it. Those are the introspection endpoint, where one exists, and `jwks_uri`. The value `S256` also has to remain listed in `code_challenge_methods_supported`. Check these entries after editing the document for split metadata, the method that gives browsers one hostname and Claude a tunnel hostname.